**Briefing: Canva constraints in the social-content-engine skill**

**Background.** Anthropic's small-business plugin lives in the GitHub repository anthropics/knowledge-work-plugins, and social-content-engine is one of its skills. The skill's file `reference/gotchas.md` collects common failure modes, pairing an explanation of why each matters with bad and good examples. Two of its entries restrict how Claude may use Canva: one concerns which rows get designs, and the other concerns how fast designs are requested.

**Scope.** Emails from this skill are text-only, and Canva has no place in the email path. The file gives its reasons: autofilling a Canva email template leaves placeholder graphics, namely stock landscapes and blank rectangles, in service-grid tiles, and variation thumbnails do not render in chat. The ban covers even one design, whether it is offered as a finished asset, a visual reference or a template preview.

**Rate limit.** By the file's account, Canva allows 100 API requests per minute per token. A design takes about 5 calls once autofill, export and polling are counted. On those numbers, a campaign of 10 rows with 4 candidates apiece yields 40 designs and about 200 API calls, and running requests in parallel worsens the problem.

**Pacing.** To stay under the cap, the skill has Claude generate one row at a time during Step 6. Parallel requests are confined to the 3 candidates of the current row, and a 30-second pause comes before the next row begins:

```
Step 6: row 1's 3 candidates fire in parallel → 30s pause → row 2 →
30s pause → row 3 → …
```

The gotchas file estimates the resulting pace at about 12 designs per minute, which it considers well under the quota.